**I'm using OIDC, so I thought my MCP Registry workflow needed zero secrets. Is that right if it also publishes to npm?**

Not quite. GitHub OIDC removes the need for a secret to log in to the MCP Registry, but your package registry may need credentials of its own. The npm-based example workflow in GitHub Actions publishes the package to npm before publishing the server, and that step requires an `NPM_TOKEN` secret containing your npm token, handed to `npm publish` as the `NODE_AUTH_TOKEN` environment variable:

```yaml
- name: Publish package to npm
  run: npm publish
  env:
    NODE_AUTH_TOKEN: ${{ secrets.NPM_TOKEN }}
```

The same step appears in the OIDC, PAT and DNS versions of the example. The MCP Registry is currently in preview.